**Q: Can the Claude API itself hand a refused request to a different model, or is that a second call from me? And do I pay to cache the prompt all over again?**

The API can do it. With server-side fallback, it retries the refused request on a fallback model within the same call and returns one response, so your code makes no second call.

Your billing question is covered by a related feature, fallback credit. A retry of a refused request on another model is billed as if the conversation had been on that model from the start, which means you do not pay the prompt-cache write twice. Both features relate to classifier refusals, where the safety classifiers on some models decline a request.